A skill, a folder of written instructions that Claude follows when a job calls for it, can be made by asking Claude for one in a chat. An example request is: "I want you to make a skill where every time I ask you to describe a dog, you write a description where every word starts with the letter A." Claude may save the skill right away. If Claude can't save skills for the user, the user can ask it for a step-by-step guide.